**`thinking` blocks as the evidence that Claude reasoned**

`thinking` blocks in a Claude API response confirm that Claude thought on that request. On models that support thinking with tool use, such as Claude Opus 5.6, they aren't promised at every step of a tool loop, since Claude decides the need again per request. The first request after user input typically holds most of the reasoning. A request that does nothing but process tool results can skip thinking at any effort level, `xhigh` and `max` included.